Results come last in Anthropic's start-to-finish Python example of a Claude Message Batch, because the requests are processed asynchronously and the script first waits for the work to finish. Waiting here means fetching a fresh batch object at 10-second intervals and examining its status field. When `processing_status` reads `"ended"`, polling with `client.messages.batches.retrieve()` stops and the script moves on to `client.messages.batches.results()`.

```python
batch = client.messages.batches.retrieve(batch.id)
while batch.processing_status != "ended":
    time.sleep(10)
    batch = client.messages.batches.retrieve(batch.id)

outcomes = client.messages.batches.results(batch.id)
```